**The IRC's offline health dashboard and multi-month trend analysis**

The International Rescue Committee (IRC), a humanitarian nonprofit, used Claude Enterprise to build an offline health dashboard: a single HTML file into which staff drag and drop a facility's Excel file, with no connectivity or coding required. According to Anthropic's customer story on the IRC, one outcome of the dashboard was multi-month trend analysis, meaning that teams could follow health indicators across several months together. The story says this kind of analysis used to be impossible when data was reviewed one month at a time.